**Biomni in Four Stages: Scope, Model Choice, Performance, Access**

Anthropic's customer case study tells the story of Biomni without calendar dates or Claude version numbers, but the account falls into four stages.

**Stage 1: Scope.** Stanford researchers created Biomni as an AI agent that lets scientists automate complex biomedical workflows. Its range runs from reviewing literature, through bioinformatics analysis, to designing protocols for wet-lab experiments. The case study lists the organization as small, located in North America, active in life sciences and beneficial deployments, and building on the Claude Platform.

**Stage 2: Model choice.** An extensive evaluation of AI models ended with the selection of Claude. In the words of Huang, from the Biomni team, "Claude demonstrated the best performance across our benchmarks, particularly in scientific and biological knowledge, coding ability, and agentic workflows." That statement describes the team's own comparison of candidate models.

**Stage 3: Performance.** For the Biomni agent running with Claude, the case study reports human-level performance on two LAB-bench benchmarks, DbQA and SeqQA. It separately reports state-of-the-art performance on Humanity's Last Exam and on 8 biomedical tasks.

**Stage 4: Access.** Biomni is now freely accessible to scientists worldwide at biomni.stanford.edu, which the case study credits to the collaboration between the Biomni team and Anthropic. The case study describes that collaboration as continuing, with Biomni expanding what automated research can do as Claude's capabilities improve.